# How the Claude Academy course on Amazon Bedrock is organized

The Claude Academy course "Claude with Amazon Bedrock" lists seven modules. In order, they are Course introduction (1 lesson), Working with the API (9 lessons), Prompt engineering (6), Tool use (13), Retrieval Augmented Generation (10), Model Context Protocol (12), and Agents (7). Tool use is the longest module by lesson count, and the single introductory lesson is the starting point for the fundamentals.

The three modules that follow the introduction deal with calling Claude, instructing it, and extending it.

"Working with the API" handles the mechanics of calling Claude on Bedrock. Across its 9 lessons, a developer studies API authentication, basic requests, conversation management, system prompts, and structured output generation.

"Prompt engineering" turns to the wording of what is sent. Its 6 lessons aim at writing prompts that actually work, and they concentrate on prompting strategies, evaluation frameworks, and systematic testing approaches. Testing therefore sits beside writing in this module.

"Tool use" is about extending Claude with custom tools and functions. Its 13 lessons have the learner build apps with function calling, multi-turn tool interactions, and batch tool calling, and they also make use of built-in utilities. One stated outcome of the course is the ability to design and integrate custom tools with JSON Schema, a format for describing the shape of JSON data, for function calling and batch processing.

The remaining three modules come afterward in the listing: Retrieval Augmented Generation, then Model Context Protocol, and finally Agents.